An airline catering company keeps its Kubernetes configuration in sync with Argo CD, and its menu-planning agents run on an old release of self-hosted Claude Managed Agents. The team wants a shutdown sequence that stays shut down.

Turn off automated sync before touching anything, because Argo CD or a similar tool can undo your changes and restart what you stop. Then work in this order:

1. Stop clients from sending messages and let sessions finish.
2. Gracefully stop each session of any workers outside the sandbox chart.
3. In every environment, stop the dispatcher, which manages sandboxes, and delete the sandbox pods.
4. Stop the servers last.

Servers go last because sandboxes stopped without a running server lose unsaved memory store files. Leave sync off until everything runs again and the tool's source matches what you deployed.